**Q: Format of the judge's reply after finalizing in /math-proof:siege?**

Under 200 words, with a fixed opening. The FINALIZE BRIEF of the math-proof plugin's siege skill requires a first line beginning exactly with one of these strings:

```
MAIN CLAIM: PROVED
MAIN CLAIM: NOT PROVED
```

That is the verdict of the Status section on the main claim of `proof.md`. On the same line come a dash and the main claim in one clause, and the Status paragraph follows. PROVED has a specific meaning here: the document's main result is complete, whether that result is a proof or a disproof of the claim. A finished disproof is therefore reported as PROVED.